**`BetaRequestMCPServerURLDefinitionParam` (Anthropic Go SDK, beta)**

`anthropic.BetaRequestMCPServerURLDefinitionParam` describes one MCP server for the MCP Connector, a beta Claude API feature. An entry sets `URL`, the server's address, and `Name`, the label that the request's MCP toolset repeats in `MCPServerName`. A slice of these structs is assigned to `MCPServers` on `anthropic.BetaMessageNewParams`.

```go
MCPServers: []anthropic.BetaRequestMCPServerURLDefinitionParam{
    {URL: "https://mcp.example.com/mcp", Name: "my-server"},
},
```